Someone with a leaky faucet, a landscape design idea or any other question about repairing, maintaining or improving a home can raise it in Claude and get matched with local professionals. The plugin that does this matching is Thumbtack. In its Claude marketplace listing, Thumbtack says it has pros for every home project and gives faucets and landscaping as examples of that span.